**`organization_ids[] may only contain this tenant's organizations` (400)**

The message `organization_ids[] may only contain this tenant's organizations` comes with a 400 error on a request sent with a Claude for Government tenant usage key. These beta keys read usage and estimated cost through the Analytics API, and the `organization_ids[]` parameter limits a request to the organizations it names. Fix the error by using the `id` values from the `organizations` list in the response.